A vendor sells a contract-summarizing tool, written in Rust, to customers who each reach Claude through a different cloud. One uses Amazon, another Google, a third Microsoft. The lead developer wonders whether each needs separate connection code written from scratch.

The Anthropic Rust SDK (in beta) ships a client for each cloud platform. Each client sits behind a Cargo feature, an optional part of the `anthropic` crate, and its module is imported from `anthropic::platforms`.

| Feature | Platform | Module |
| --- | --- | --- |
| `bedrock` | Amazon Bedrock | `bedrock_mantle` for `bedrock-mantle`, `bedrock` for `bedrock-runtime` |
| `aws` | Claude Platform on AWS | `aws` |
| `vertex` | Claude Models on Google Cloud (Google managed) | `vertex` |
| `google-cloud` | Claude Models on Google Cloud (Anthropic managed) | `google_cloud` |
| `foundry` | Microsoft Foundry | `foundry` |

For the Microsoft customer, the developer runs:

```bash
cargo add anthropic --features foundry
```

The feature `google-cloud` is spelled with a hyphen, while its module `google_cloud` uses an underscore.